**Q: I skimmed the deployment-orchestrator agent in the `enterprise-devops` sample and recall that its declared capabilities were all about pushing out releases, with nothing on approvals. Right?**

No, approvals are on the list. In the sample `enterprise-devops` plugin, the advanced example in the plugin-structure skill of Anthropic's plugin-dev plugin, the frontmatter of `agents/orchestration/deployment-orchestrator.md` has a `capabilities` field with five items:

```yaml
capabilities:
  - Plan and execute multi-stage deployments
  - Coordinate service dependencies
  - Monitor deployment health
  - Execute automated rollbacks
  - Manage deployment approvals
```

The fifth item is the approval work that you remembered as missing. The first covers planning and executing deployments in several stages, and the middle three cover coordination of dependencies between services, health monitoring and automated rollbacks.